**What a client reads from an organization listing**

A client that lists organizations through the Claude API's Compliance API needs three things from each response: the organizations themselves, a sign of whether any remain, and a way to fetch the rest. `GET /v1/compliance/organizations` supplies one top-level field for each. The organizations are in the array named `data`, the true-or-false signal for remaining records is `has_more`, and the token for the following page is `next_page`. That last field is optional and can be null, so code shouldn't assume it always contains a string.